`meetingbot-recall-sample` and `zoom-chatbot-claude-sample` are two official Zoom sample repositories that use Claude, as listed by the partner-built Zoom plugin in Anthropic's `knowledge-work-plugins` repository. The first is a meeting bot built with Recall.ai and Claude, and it appears among the Zoom Apps SDK samples. The second, filed under Team Chat & Chatbots, is described as "Anthropic Claude in Team Chat". Both repositories are hosted under github.com/zoom.